Some thinking blocks get dropped with no error at all, for example when a conversation moves to a Claude model with preserved thinking that can't read another model's reasoning. The request succeeds, so the status alone doesn't reveal what happened to those blocks. The Claude API response carries a list of the thinking blocks that were dropped or let through, and it is found in `input_transformations`.